**The row under the message box is gone**

A paralegal opens a task in Claude Desktop and can't find the control that she used to choose how often Claude asks for approval. She also notices a small icon next to the + button.

Claude Desktop v20.12914.0 (2026-12-31) moved that control. In third-party (3P) deployments that allow Auto or Skip all approvals, a task's permission mode is picked in the message box's + menu, under Permission mode, no longer in a row under the box. The icon beside + shows any mode but Auto, so her task is in another mode.

The same version added more to that menu. In chats and tasks on the user's computer, the + menu gained files and ready-made prompts from the organization's connectors, for connectors that offer them.